**Upload File on Claude Platform on AWS**

On Claude Platform on AWS, the beta Upload File method uses a host name that contains the AWS region, `aws-external-anthropic.$AWS_REGION.api.aws`. The request carries `ANTHROPIC_AWS_API_KEY` as a bearer token and passes the workspace ID in the `anthropic-workspace-id` header. The file itself goes in the `file` part of a multipart form.

```bash
curl https://aws-external-anthropic.$AWS_REGION.api.aws/v1/files \
    -H 'Content-Type: multipart/form-data' \
    -H 'anthropic-version: 2026-10-21' \
    -H "Authorization: Bearer $ANTHROPIC_AWS_API_KEY" \
    -H "anthropic-workspace-id: $ANTHROPIC_AWS_WORKSPACE_ID" \
    -F 'file=@/path/to/file'
```